"Deals die in the silence between meetings," Badger Maps writes in its Claude marketplace listing for Badger Maps (Standard). Its proposed remedy is to have Badger AI work from the notes a sales rep takes in meetings, write a personalized message for each customer and send it automatically, so that, in the company's words, "the right message goes to the right person at the right time." Badger Maps calls this feature Automated Follow-Up Emails.